An agent loop on Claude Haiku 5.5 has two thinking rules to respect. When it returns tool results through the Messages API, it includes the `thinking` blocks it received exactly as they came. When it wants reasoning ahead of a tool call, it must not force the call, because `any` or a named tool makes the call the first thing in the response, with no thinking. The alternative is to state in the prompt when to use the tool and leave `tool_choice` on `auto`:

```json
"tool_choice": { "type": "auto" }
```